**I'm new to the `ant` CLI. In the claude-quickstarts Docker self-hosted sandbox demo there's one Markdown file for the agent, with YAML on top and a paragraph underneath. What happens to each half when I run `ant apply`?**

Each half of `agents/sandbox-demo.md` has its own job. `ant apply` sends the YAML frontmatter, meaning the block between the two `---` lines, as the agent's configuration. That covers settings such as `name`, `model` and `tools`. The prose below the frontmatter is sent as the agent's system prompt.

Afterwards the command writes the agent's ID and version into `claude-lock.json`. In the demo's one-time setup you run it from `managed-agents/self-hosted-sandboxes/docker`:

```sh
ant apply .
```

That same run also creates the self-hosted environment and records its ID in the lock file.